**Where do I find when someone earned a Claude Academy badge?**

*We want to post a shout-out when a teammate earns a badge. Our services are a mix of Go and Java, so I'd appreciate the names in each language.*

Read `badge_issued_at` on the enrollment, the record of one member in one course that the Admin API lists for Claude Enterprise organizations. That field tells you whether the member got the course's badge and when, with a value such as `"2026-10-08T18:04:10Z"`.

The spelling varies by SDK. Go and C# use `BadgeIssuedAt`, Java uses `badgeIssuedAt()`, and PHP uses `badgeIssuedAt`. Use this field for badge questions only. For course completion, check that `status.type` is `completed`, since some courses have no badge.